When `human_review_exemption_not_approved` or another 400 approval error comes from a Claude Platform workspace with Enterprise Frontier Safeguards (EFS) on, the platform inspects two features, `storage` and `human_review_exemption`. Their state decides the next move:

* If either is still `inactive` after a few minutes, the platform follows the fix for an inactive feature.
* If both are `active` and refusals continue a few minutes later, the platform asks its Anthropic account team.